**The capture-then-send pattern for `ant`**

`body=$(cmd) && ant ... <<<"$body"` is the pattern for using a command's output as a request body in `ant`, Anthropic's CLI for the Claude API. Command substitution stores the complete output in a variable first. The `&&` keeps `ant` from running if the command fails. The here-string (bash and zsh) then supplies the finished body on stdin.

```sh
body=$(python3 gen.py) && ant ... <<<"$body"
```

It replaces a direct pipe, which is unreliable because `ant` waits at most 10 ms for stdin.